Up to 100 organizations per call is the limit when Claude fills a new segment of attributed accounts in Common Room, so a longer list goes in over several calls. The limit appears in Step 6 of roi-attribution, the skill in the partner-built Common Room plugin (Anthropic's knowledge-work-plugins repository) that ties rep activity to Salesforce opportunities. Once the organization segment exists, the tool that adds its members is `commonroom_update_object`.